Standing in her allotment, Siobhan notices spots on her tomato leaves and wants Claude to look at them. She would like to go from her Android home screen to a photo in a Claude chat in one move.

The camera button on the Claude Android widget is made for this. Tapping it does two things: it starts a new chat and immediately opens the camera. Siobhan then captures an image of the leaves and shares it with Claude for analysis. The camera button is one of three on the widget, alongside the main chat button with Claude's spark icon and the microphone button for voice dictation. To use it, she needs the widget on her home screen, and it is available on Android 8.0 Oreo and above. The chat she begins with the camera button counts toward her usage limit.